**Endpoint-managed settings for stronger enforcement**

Endpoint-managed settings are Claude Code settings deployed directly to devices through MDM configuration profiles, registry policies, or managed settings files. On devices enrolled in an MDM solution, they provide stronger enforcement guarantees than server-managed settings, because the settings file can be protected from user modification at the OS level. They don't reach cloud sessions in Anthropic-hosted environments, so organizations whose developers run those sessions should configure server-managed settings as well.